**Q: New to MCP. In TypeScript, do I need one object to find out which tools a server has and another to run them?**

One object does both. In the TypeScript SDK for the Model Context Protocol (MCP), version 2.0.0 or higher, `Client` is the single object through which your program talks to an MCP server. Listing the tools is a method on it, and so is calling a tool.

You import it from `"@modelcontextprotocol/client"`, connect it, and use that same instance afterwards. In this snippet from a class method, `this.mcp` is the `Client` and `this.transport` is a `StdioClientTransport` holding the command that starts the server:

```typescript
await this.mcp.connect(this.transport);
const toolsResult = await this.mcp.listTools();
```

Tool calls then go through `this.mcp` as well.